**Our plant runs Claude for Manufacturing against Infor M3, and a list call came back with "Record does not exist". Did the check fail?**

No. In the Claude for Manufacturing plugin, the shared ERP connector file, `shared/erp-connectors.md`, explains that Infor M3 returns an empty result as an error. When a list call says "Record does not exist", it means none were found. The plugin's skills are told to report that result as empty. They must never call it a failed check, and they must never report it as zero, following the plugin's `absent-is-not-zero.md` rule. Every other M3 error is handled differently: it counts as a failed check, and the skill reports it along with the call that failed.